**Q: When does srt on Windows notice variables like `CARGO_HOME` or `GNUPGHOME`, and what happens if I set or unset one later?**

The Anthropic Sandbox Runtime (Windows alpha) protects credential stores that such variables move within your profile. It reads them from the environment that `srt-win profile grant` runs in and records them with the profile read grant, shown as `env_exclusions` in `srt-win profile status`.

A later run never drops them, whether the variable changes, goes away, or you pass `--replace-excludes`. They stay protected until the grant is forgotten.

A variable set after the grant was made takes effect at the next `srt-win profile grant`. Until then a moved cargo home is not offered as `CARGO_HOME`, and the status reports this under `env_withheld`.